Protein structures are held in RCSB PDB, protein knowledge in UniProt, and genomic data with annotations in Ensembl. Annotations of biological process, function, and location come from Gene Ontology, bioactive molecule and drug discovery data from ChEMBL, and GenBank, RefSeq, and the SNP database from NCBI. Claude can reach each of these externally owned biological databases through one Claude Desktop App desktop extension, the ToolUniverse integration, which does not vouch for their accuracy, completeness, or availability.